An analysis that stretches over several related Claude API requests benefits when state carries from one request to the next. With programmatic tool calling, where Claude invokes your tools from code in a sandboxed code execution container, you maintain that state by reusing the container. How do you know that reuse is working as intended? Track the identifier of the container across the requests. Monitoring container IDs is the debugging check for proper reuse.